**`strict` unset or `true` with a `plugin.json` present**

`strict: true`, or no `strict` value at all, in a Claude Code marketplace entry lets the entry add to a plugin that has its own `plugin.json` manifest. Claude Code loads the manifest, then appends the entry's `commands`, `agents`, `skills`, `outputStyles`, and `themes`. The `hooks` field follows a separate rule that works per event: matchers the entry declares for an event replace the manifest's matchers for that same event. An event declared only in the manifest keeps its matchers.